Live esports commentary has to keep pace with the match, so a streaming studio runs its caption writer in fast mode. Refusals are handed to a backup model, and the producer would accept ordinary speed for those replies if they came at ordinary prices.

The handoff is server-side fallback, which retries a refused request on another model and bills each attempt separately. Any attempt that runs in fast mode follows fast mode pricing, and that includes a fallback attempt. To opt the backup model out, the developer adds this setting to that model's entry in `fallbacks`:

```json
"speed": null
```

With `speed` set to `null`, that entry runs at standard speed and standard prices. Server-side fallback is a beta feature, used with the header `server-side-fallback-2026-07-01`, on the Claude API and Claude Models on Google Cloud (Anthropic managed).